Someone juggling responsibilities at the office and at home may want a collaborator who can support them on all of it, big and small. Anthropic makes an AI assistant for this purpose, and people work with it through a chat conversation. The assistant is called Claude, and the things a person brings to it can come from work life or home life alike.